**What's the default page size for List Workspace Rate Limits? I assumed I'd always need to write a paging loop.**

No paging loop is needed if you leave `limit` out. On the Claude API's `GET /v1/organizations/workspaces/{workspace_id}/rate_limits` endpoint, omitting `limit` returns every remaining matching entry in a single page, and `next_page` comes back as `null`. The `limit` query parameter is optional and caps how many items a page holds; valid values run from `1` to `1000`. Paging matters only when you set a `limit` small enough to truncate the result. In that case the response carries a `next_page` cursor that you follow to get the rest.